**Getting Claude Code ready to scaffold MCP Apps without copying files**

A Claude Code user who wants the agent to build an interactive UI application for the Model Context Protocol (an MCP App) does not have to clone a repository and copy folders by hand. Adding the marketplace comes first:

```
/plugin marketplace add modelcontextprotocol/ext-apps
```

The install command follows:

```
/plugin install mcp-apps@modelcontextprotocol-ext-apps
```

Together, the pair installs the MCP Apps skill, a folder of instructions and resources that Claude Code lists as `create-mcp-app`.